**The "latest" mark in the MCP Registry**

"Latest" is a mark that the MCP Registry (in preview) applies to a server version at publication time. When a Model Context Protocol (MCP) server is published, the registry attempts to parse its version as a semantic version string so that it can be sorted, then marks it "latest" if appropriate. A version that fails to parse is treated differently: it always receives the "latest" mark.